**Twelve causes of an unapplied fallback credit**

A `fallback_credit_token` sent to the beta Claude Messages API can fail to reprice the retry, and the cause is always drawn from a fixed set. Three values begin with "wrong": `wrong_organization`, `wrong_platform`, `wrong_workspace`. Two begin with "continuation": `continuation_excluded`, `continuation_only`. Two end in "unavailable": `reprice_unavailable`, `temporarily_unavailable`. The remaining five are `body_mismatch`, `expired`, `invalid_target_model`, `not_enabled` and `variant_fields_present`. New values come only through deliberate schema updates. This closed enum is the `reason` field of a `not_applied` status in `usage.fallback_credit`.